Model selection and effort is the seventh and last lever in the Claude Cookbook's cost checklist for the Claude API. The task is to find the cheapest tier that still clears the product's quality bar. Its late position is deliberate: it is the easiest lever to pull, but it directly constrains the intelligence of the product.